**What injected tool output can and can't do**

Injected tool output, meaning attacker-influenced text returned by a tool on the Claude API, can't get past checks that the application enforces in its own code. It can still change which approved step or listed value Claude uses, and when Claude uses it. Treating output as untrusted, labeling where third-party text came from, and escaping angle brackets all lower this risk. None of these practices removes it.